# Onboarding memo: where server-side fallback works

**To:** new backend engineers
**Re:** when to send `fallbacks`

Server-side fallback makes the API retry a refused request on a second model. Before adding it to a service, confirm the points below.

**Platform.** The feature is in beta on the Claude API and on Claude Models on Google Cloud (Anthropic managed). A platform that doesn't take the field answers with the 400 error `fallbacks: Extra inputs are not permitted`. Use client-side fallback there.

**Beta.** Send `server-side-fallback-2026-07-01`. Leaving out an accepted `server-side-fallback` beta produces that same "Extra inputs" message, so check both the beta and the platform when you see it. The earlier `server-side-fallback-2026-06-01` beta rejects `"default"` with `fallbacks: Input should be a valid array`; a service on it must either upgrade or pass a list of entries.

**Model.** Ten models are supported:

- Fable: `claude-fable-5-2`, `claude-fable-5-1`, `claude-fable-5`
- Mythos: `claude-mythos-5-2`, `claude-mythos-5-1`
- Opus: `claude-opus-5-6`, `claude-opus-5-5`, `claude-opus-5`
- Sonnet: `claude-sonnet-5-6`, `claude-sonnet-5-5`

Claude Haiku 5.5 is an example of a model with no fallback models. Listing any for it returns a 400 error:

```text
'{model}' does not support the `fallbacks` parameter.
```

For a service on such a model, remove `fallbacks` and write the retry in the client.

**Existing retry code.** Keep it. A safety classifier's refusal is the sole trigger for a fallback, which means that rate limit and overload errors still reach the client and need to be retried there.